**MCP and skills together in Claude Code**

MCP, the protocol that connects Claude to external services, and skills, which hold knowledge and workflows, work well together in Claude Code. MCP supplies the tools for an external system, and a skill teaches Claude how to use those tools effectively. A skill might contain the team's database schema and query patterns, or it might define a `/post-to-slack` workflow that includes the team's message formatting rules.